`AGENT_AUTH_TOKEN` carries the bearer token that protects the Modal deployment (tier 2) of the Python Claude Agent SDK agent in the Claude Cookbook recipe "Hosting your agent". Tier 1 (Docker) and tier 3 (Kubernetes) assume an authenticating gateway in front of the agent, but the Modal tier has none. The deploy script `modal_app.py` therefore generates a token for each deploy and passes it to the sandbox under this name. Since nothing else gates the public URL, the URL and the token should not both be shared.

```python
auth_token = secrets.token_urlsafe(32)
modal.Secret.from_dict({"AGENT_AUTH_TOKEN": auth_token})
```